**Where to define a helper's helper**

Yuki maintains an open-source translation tool. She already has a custom Claude Code assistant that audits locale files, and she wants it to call a smaller checker for each language. She wonders whether that checker needs a special location and which model will run it.

What she is building is a nested subagent: a subagent spawned by another subagent and not directly from the main conversation. Claude Code needs no separate place for it. A nested subagent is defined in the same scopes as a top-level subagent, so Yuki defines the checker the way she defined the auditor. As for the model, a nested subagent she defines runs by default on the model of the subagent that spawns it. Her checker therefore follows the auditor's model by default.